**Our users put cost codes on their sessions. Where do I read them?**

*Also, one request came back 503 and I'm not sure whether to trust a retry.*

Both Compliance API remote session endpoints, the list and the messages endpoint, return a `tags` object in the same format as a chat's:

```json
"tags": {
  "cost_code": "CC-4410"
}
```

For a single session's current tags, read `session.tags` in its transcript response. Tags exist only at eligible Claude Enterprise organizations, and a user can set them only on a session that they own and that isn't in a project.

One cause of a 503 is that the API couldn't read one session's tags, which fails the entire request. Retry it with backoff.